**Moving Claude Code's settings, history, and plugins**

Claude Code keeps its settings, session history, and plugins under one configuration directory, normally `~/.claude`. To store them somewhere else, point the environment variable `CLAUDE_CONFIG_DIR` at the new location:

```bash
export CLAUDE_CONFIG_DIR="/home/you/.claude-work"
claude
```

User settings and managed settings can also carry the variable, provided it is written as an absolute path and not with shorthand such as `~`. An entry in project or local settings has no effect.